**Top-level search results beyond pre-fetched content**

Top-level search results are `search_result` blocks (source, title and citable text) written directly into a Claude Messages API user message, with no tool call involved. Besides delivering content that was fetched earlier, this method serves two other purposes. Batch processing is one: several search results go to Claude at once in a single message. Testing is the other: since the developer knows exactly what each block says, the returned citations can be checked against it. Citations must be enabled on the blocks for such a test, because they are off by default.